**Keeping HTML preview scripts from running in SSH remote sessions**

Opening an HTML file in Claude Desktop 19.56994.0 or later usually shows a preview, since that is the default for most such files, and the page's scripts start immediately. An administrator who doesn't want previewed files to run their scripts during SSH remote sessions can block this on the device through Claude Code managed settings, bearing in mind that new managed settings can override Claude Desktop's policy and its sandbox. The key to set to `true` is `disableRemotePreviewScripts`:

```json
"disableRemotePreviewScripts": true
```